Imagine a C# backend and a TypeScript worker that both need Claude through Google's Agent Platform. Each adds a Vertex-specific Anthropic SDK package for Claude Models on Google Cloud (Google managed). The C# project runs `dotnet add package Anthropic.Vertex`, and the TypeScript project runs `npm install @anthropic-ai/vertex-sdk`. The client names differ between the two languages: C# code works with `AnthropicVertexClient`, while TypeScript code works with `AnthropicVertex`.